A persona can fail because it was invented from assumptions with no research data behind it, because nobody updates it while the product and market evolve, or because it changes no product decision and therefore has no use. These failures are labeled fictional personas, static personas and personas without implications. All three appear among the common persona mistakes listed in synthesize-research, a skill within Anthropic's product-management plugin.